Last February a florist shelved the notes that its Valentine's ordering agent had gathered about suppliers. A year on, the developer hopes to switch them back on, rename them and hand them to this season's runs.

The notes were a Claude Managed Agents memory store (public beta), and shelving meant calling `archive`, which has no reverse. An archived store cannot be unarchived, cannot be updated, and cannot be attached to new sessions. Its memories, the individual text files, cannot be created or updated either.

Some operations remain open through the API: reading the memories, deleting them, redacting past versions, and deleting the store itself. Read access gives the developer a way forward. She reads the old supplier notes, creates a new store for this season, and writes the useful content into it. A store that will be needed again next year should stay unarchived.